**The `chan_` ID when an upgrade copies no tags**

The `chan_` ID identifies the project created by upgrading a classic project, which bundles chats and keeps its `claude_proj_` ID. When the upgrade doesn't copy the classic project's tags, usage under the `chan_` ID from before a tag is set on that ID has no tag value in a report by project tag. This applies to usage and cost reports in Claude Platform's Usage and Cost Analytics API, a beta feature with the header `analytics-usage-cost-2026-08-24`.